# Source profiles: where chat ranks first in Enterprise Search

In the `source-management` skill of Anthropic's Enterprise Search plugin, chat holds first place for two named query types: decision queries ("What did we decide...") and people queries ("Who works on..." or "Who knows about..."). The profiles below show what each connected tool contributes to those two types. The skill's rankings weight results, and no source is skipped for ranking low.

**Chat** is first in both. It contains the conversations where decisions happen, and it reveals message authors and channel members.

**Email** is second for decisions, where it supplies confirmations and announcements. For people questions it drops to fifth and last, contributing email participants.

**Cloud storage** is third in both orderings. Meeting notes and decision logs serve decision queries, while document authors and collaborators serve people queries.

**The wiki** is fourth for decisions, useful if decisions are documented there. It does not appear in the people ordering.

**The task tracker** is fifth for decisions, relevant if decisions are captured in tasks. It rises to second for people queries because tasks have assignees.

**CRM** is fourth for people queries through its account owners and contacts. The decision ordering does not list it.

Chat also heads the default order that the skill uses when a query's type is unclear, on the grounds that it has the highest volume and is the most real-time. In that default, email follows, then cloud storage, wiki or knowledge base, task tracker, and CRM.